**MCP App**

An MCP App is interactive UI that an MCP server renders inside a Claude conversation. An interactive chart and an interactive map are examples. Adding one is optional, so a server that acts as a Claude connector works without it. A developer who wants an MCP App builds it as part of the same MCP server, and deciding whether to include it is one step in planning that server.